Character consistency, in an application where Claude plays a role, means that the persona stays the same from one response to the next. Maintaining it requires deliberate prompting by the developer. Claude Platform recommends two techniques for the purpose. The first is to use a system prompt to set the role, defining who Claude is and what personality it has. The second is to prepare Claude for possible scenarios by listing common situations together with the expected responses.